Auction updates reach a collectibles assistant at any moment, and the developer pushes each one into the conversation the instant it arrives, sometimes right after Claude's reply and sometimes just ahead of the bidder's next message. The assistant runs on Claude Opus 5.5, which supports mid-conversation system messages (`role: "system"` entries in `messages[]`) with no beta header, where the platform offers them.

The Claude API sets two placement rules for such a message. It must follow a `role: "user"` message, or an `assistant` message ending in server-tool use. It must also be either the last entry in `messages` or be followed by an `assistant` turn. So the app holds each update until the bidder writes, then appends it:

```json
"messages": [
  ...history,
  {"role": "user", "content": "Should I raise my bid?"},
  {"role": "system", "content": "Lot 14 now closes in five minutes."}
]
```

Once Claude's reply follows it, the position remains valid.